An integration engineer named Priya gets an empty `data` array back when she asks the Claude API which versions of Anthropic's list exist. Her colleague's script shows versions, so she assumes her credentials are broken.

The first thing to inspect is the `policy` query parameter of `GET /v1/user_profiles/eligibility_lists`, the beta List Eligibility Lists endpoint that only Anthropic-approved platforms can call. This required string is the policy attestation key, the key that names the eligibility list she wants; `efs_edc_20261119` is an example of such a key. When the value names no list, the endpoint returns no versions, so a typo produces exactly the empty result she sees.

She compares her request with her colleague's, finds `efs_edc_2026119` with a digit missing, and corrects the argument to `-d 'policy=efs_edc_20261119'`.